The bill for a car-wash chain's review-reply writer on Claude Sonnet 5.6 is higher than the owner likes. A developer tried changing how much of Claude's reasoning is shown, and the cost stayed the same, because `display` doesn't change what Claude generates or what is billed.

The Claude API has two separate controls here. `thinking` sets whether Claude thinks in thinking blocks. Effort, at `output_config.effort`, sets how much work goes into the whole response. Lowering effort is the way to reduce cost or latency, since it scales down everything, thinking included:

```json
{
  "model": "claude-sonnet-5-6",
  "output_config": {"effort": "low"}
}
```

Switching thinking off is not an alternative on this model: Claude Sonnet 5.6 always uses adaptive thinking and returns a 400 error for `{"type": "disabled"}`.